Subscribers keep telling a community theater's box office manager that the season announcements land in their junk folders. Many other messages come back undelivered.

The ActiveCampaign plugin for Claude includes `deliverability-advisor`, which diagnoses and fixes email deliverability issues, meaning problems with messages reaching their recipients' inboxes. Its entry in the plugin listing says to use it when a user mentions any of four things: emails going to spam, high bounce rates, domain authentication (SPF/DKIM/DMARC), or sender reputation problems.

The manager's complaints match the first two directly, since junk folders are spam placement and returned messages are bounces. A question about the theater's SPF, DKIM or DMARC setup, or about its reputation as a sender, would also belong with `deliverability-advisor`.